**One careful engineer, forty who never thought about it**

At a robotics startup, one firmware engineer wraps every third-party AI tool process in a container. Her colleagues run the same tools directly under their own accounts. The security lead realizes that protection depends on who happens to care.

These tools are local Model Context Protocol (MCP) servers. Run as a bare process, such a server can read anything the user's account can read, including SSH keys and cloud credentials. An organization should decide and document a default runtime posture, meaning a stated rule for how servers run on managed machines, rather than leaving isolation to each user's initiative.

The security lead writes the rule down: "third-party servers run in containers with no home-directory mounts". The stdio transport works unchanged in a container. A container is not an impenetrable boundary, but it removes the default access to the environment, files and keychain.